One `anthropic.environment.work` span exists for each work item that a Managed Agents self-hosted sandbox handles, and it acts as the grouping span. Under it, the environment worker in the Python, TypeScript, and Go Anthropic SDKs emits an OpenTelemetry span per tool that it runs and per request that it sends. These tool spans originate in the SDK instead of the API because your sandbox executes the tools. For a request that delivers a tool result, the API span nests under that request's SDK span.